**`multiSelect` (Claude Agent SDK)**

`multiSelect` is a field on each question in the input of `AskUserQuestion`, the tool Claude calls in the Claude Agent SDK to ask clarifying questions. When it is `true`, the user can select multiple options. In the question below, the user may choose both "Introduction" and "Conclusion":

```json
{
  "question": "Which sections should I include?",
  "header": "Sections",
  "options": [
    { "label": "Introduction", "description": "Opening context" },
    { "label": "Conclusion", "description": "Final summary" }
  ],
  "multiSelect": true
}
```